**Hiding a tool versus blocking some of its calls**

To stop `rm` commands in Claude Code while Claude keeps its shell access, write a deny rule with a pattern, `Bash(rm *)`. This scoped form leaves Bash usable and rejects the calls that match when Claude tries them. To take the shell away completely, deny the tool by its bare name, `Bash`, which drops it from Claude's context. If the bare-name rule is introduced during a session, Claude loses the ability to call that tool starting with its next tool call.